An indie game studio's build engineer triages playtest notes from the command line. She has been piping Claude's prose through text filters to find out who wrote each note and whether they want a demo build.

The `ant` CLI can request JSON outputs, the structured outputs feature that makes Claude's reply follow a schema. The command `ant messages create` accepts the request as YAML in a heredoc. Under `output_config:` sits `format:`, which carries `type: json_schema` and the `schema`:

```bash
ant messages create <<'YAML'
model: claude-opus-5-6
max_tokens: 1024
messages:
  - role: user
    content: >-
      Extract the key information from this note: Omar Haddad enjoyed
      the forest level and asks for the next demo build.
output_config:
  format:
    type: json_schema
    schema:
      type: object
      properties:
        name: {type: string}
        demo_requested: {type: boolean}
      required: [name, demo_requested]
      additionalProperties: false
YAML
```

Each property gets a short entry such as `name: {type: string}`, the `required` list names the fields, and `additionalProperties: false` closes the schema. The JSON appears in the response's text content block.